A platform administrator at a logistics company is rolling out the company's own Model Context Protocol (MCP) deployment. She learns that the MCP project has a group dealing with hosting, DNS and credentials, and she considers asking it to help run her company's setup.

The MCP Infrastructure Working Group is not the right fit. It builds and maintains the MCP project's shared infrastructure and automation, and infrastructure for individuals, companies or third-party MCP deployments is out of its scope. Her company's deployment falls under that exclusion. Several other requests would miss as well: protocol and SDK design, release decisions, website content and other groups' roadmaps are all out of scope for the Infrastructure Working Group. A wish for a protocol change or an earlier SDK release therefore is not something this group decides either.